**Local sessions with more than 100,000 inference calls**

The Claude Compliance API can return at most 100,000 inference calls for one local session. Past that size, the messages endpoint delivers the earliest calls up to the limit and stops short of the session's end. The `updated_at` timestamp is then only a lower bound on the latest call, and the list and retrieve endpoints may report different values for it. Such a session is flagged by `truncated` being true; the field defaults to false and stays false for every session within the bound.